Changing `ANTHROPIC_API_KEY` doesn't alter which credential the Claude SDK sends if something of higher rank is in play. The SDK chooses among available credentials by a precedence order, and that order has places for `ANTHROPIC_API_KEY`, for `ANTHROPIC_AUTH_TOKEN`, and for others. When an application ignores the key in `ANTHROPIC_API_KEY`, look at how it sets up the SDK, because what comes before that variable is a credential passed to the SDK in code.